**Internal labels riding along to the Claude API**

To compare two thermostat-scheduling layouts, a smart-home startup passes labels like an experiment name between its services. An engineer notices those labels on the app's requests to Claude, where nobody uses them, and wants to keep only the trace link.

The labels are OpenTelemetry baggage, a set of key-value pairs carried in a W3C `baggage` header. For every request, the Anthropic SDK calls the application's propagator, the component that writes context into headers. That is how trace context such as `traceparent` reaches the Claude API. If the same propagator also writes baggage, the baggage is sent with each request too.

The fix is to register only the W3C trace context propagator. Trace context still goes to the API, and baggage stays out. Baggage is also how a `user.id` entry reaches Claude API spans, so weigh that before removing it.